Nobody at Lena's company configured download rules, yet her Windows PC caps what she can save from SSH sessions in Claude Desktop. An empty registry key is enough to cause this.

With `remoteFileDownloads` unset or empty, Claude Desktop applies `limited` (capped documents, images, and text) where it finds a sign of an administrator or can't check for one:

- A Claude Desktop profile or policy in a managed location, even per-user, whichever keys it holds
- Configuration from a bootstrap server or the Enterprise Admin Console
- A file, profile, or policy in one of Claude Code's policy locations on the device
- A `SOFTWARE\Policies\Claude` or `SOFTWARE\Policies\ClaudeCode` key in `HKLM` or `HKCU`, or the directory for Claude Code's `managed-settings.json`, even if empty

Server-managed settings, managed settings on the SSH host or in the WSL distribution, and MDM enrollment alone don't count. Lena's administrator can set the key explicitly.